**Legal range for `budget_tokens`? I tried 500.**

500 is below the minimum. On older Claude models that don't use adaptive thinking, the Claude API enables extended thinking with `thinking: {type: "enabled", budget_tokens: N}`, and `N` has two limits: it must be at least 1024, and it must be less than `max_tokens`. A budget equal to `max_tokens` breaks the second rule. These Python arguments satisfy both:

```python
max_tokens=16000,
thinking={"type": "enabled", "budget_tokens": 4096},
```

This form belongs to older models only. The parameter is deprecated on Opus 4.6 and Sonnet 4.6, and it returns a 400 on Fable / Mythos 5/5.1/5.2, Opus 4.7+, Sonnet 5+ and Claude Haiku 5.5, which use adaptive thinking.